**Where plugin files survive an update**

A Claude Code plugin that needs files to outlast version changes has a directory for that purpose. It appears the first time it is used, updates leave it in place, and its location under the plugins root (by default `~/.claude/plugins`) is `data/<plugin-id>/`. It doesn't last forever. Removing the last remaining installation of the plugin deletes it by default, with some exceptions, among them uninstalling with `--keep-data`. Plugins reach this directory through `${CLAUDE_PLUGIN_DATA}`.